**What tools did the Claude agent have in the DeepResearch Bench II runs? I assumed a sandbox and the live web, all billed.**

**Answer:** It had less than that. In Anthropic's November 3, 2026 runs of Claude Sonnet 5.5, Opus 5.5, Fable 5.1, and pre-release Fable 5.2, the agent had search and fetch tools hosted by the evaluation harness and no shell. The tools covered an Anthropic web index with nothing dated after March 17, 2026. The agent made 12 to 33 searches per task, refused attempts counted, and about a quarter of fetches returned an error.

Those tools added no charges. Each reported cost per task, such as $1.61 USD on Claude Opus 5.5, is only the model's own tokens at list prices, taken from the attempts' usage records and averaged over three runs.